A script running inside a Claude Managed Agents (beta) cloud sandbox with `limited` networking may try to call the Claude API and fail at one of two points. First, the network has to permit the connection, which requires the environment's `allowed_hosts` to let the sandbox reach `api.anthropic.com`. Second, the Claude API itself refuses certain calls, and the deciding factors are the call's action and the organization that owns its key. Until December 14, 2026, the set of refused calls is smaller.